**My understanding is that with the Outlook release, none of Claude's Microsoft 365 add-ins are still waiting on general availability. Have I got that right?**

Yes, that's correct. There are four Claude add-ins for Microsoft 365, and Anthropic's changelog states that the general availability of Claude for Outlook makes all four of them generally available. Claude for Outlook, the add-in for the Outlook inbox and calendar, had been in public beta until that release. Its move out of beta completed the set, and the Outlook add-in itself became available on all paid plans at that point.